# How to Test a Zoom macOS Meeting SDK Upgrade

These steps apply the three compatibility practices recommended in the macOS Meeting SDK versioning reference of the Zoom plugin for Claude, a partner-built plugin in Anthropic's `knowledge-work-plugins` GitHub repository. They are meant for a macOS app built on Zoom's Meeting SDK (software development kit).

**Before any upgrade: pin the package.** Fix the project to one exact SDK package. Pinning means that the version changes only when someone chooses to change it.

**Before any release: have a checklist.** The Zoom plugin's reference recommends maintaining a release checklist for two kinds of flows, those that are host-only and those that are webinar-specific. Keep it as a standing document that is carried from one release to the next.

**When upgrade testing starts: begin with custom UI.** Custom user interface (UI) features are the ones to verify first. The reference names three of them:

- annotation
- share
- immersive

**During the upgrade: re-test the contracts.** Each time the SDK is upgraded, run tests on the controller/delegate contracts again. The reference pairs this re-test with the pinning advice in a single practice: "Pin exact SDK package and re-test controller/delegate contracts on upgrade."

**At release: work through the checklist.** Go over the host-only and webinar-specific items before shipping the app on the new package.

Only one ordering rule comes from the reference itself, which is that annotation, share and immersive features are verified first in upgrade testing. It does not rank the contract re-test and the release checklist against each other.